Sequential agent workflows, which move work through predetermined execution paths, can make decisions in two ways, according to Anthropic's "Building Effective AI Agents" guide. Software-defined decision points use conditional logic based on task outcomes or system state changes. AI-driven routing lets models decide the application's control flow from intermediate results and contextual factors. The guide says a hybrid approach offers the reliability of predetermined paths together with flexibility to adapt to content analysis or dynamic conditions.